# Review comments: handling EndConversation in a Claude Code setup

A teammate proposed four measures for dealing with EndConversation, the Claude Code tool that ends the current session. The review comments follow.

**Proposal 1: pass `EndConversation` to `--disallowedTools` and add a deny rule for it.** Neither has any effect while another tool remains; the same goes for ask rules and `--tools` lists. This is intentional, since the tool touches no files or data and the safeguard depends on the session being unable to disable it. A deny rule removes it only when the rules strip every other tool and also match `EndConversation`, as `"*"` does, and no allow rule names it explicitly. A list that denies all other tools without matching it leaves it in place.

**Proposal 2: intercept it with a PreToolUse hook.** Those hooks don't run for this tool, and it never prompts for permission.

**Proposal 3: guard our GitHub Actions and `-p` jobs against Claude calling it.** The tool isn't offered there, nor in cloud sessions or Agent SDK TypeScript and Python sessions. Amazon Bedrock, Claude Platform on AWS, Google Cloud's Agent Platform, Microsoft Foundry, and cloud gateway sign-ins lack it as well. One case does reach scripts: resuming an already ended session with `-p` errors and exits with code 1.

**Proposal 4: resume an ended session to unlock it.** The transcript records the ending, so the lock returns on resume, with history intact. New prompts and most commands keep returning `Claude ended this conversation. Start a new session (or /clear) to continue.` Only `/clear`, `/resume`, `/help`, `/exit`, and `/feedback` run.